An analyst at a small biotech company has merged data from two sequencing technologies and must now decide how many genes to keep, and how to pick them when the technologies differ so much.

In the sysVI (System Variational Inference) workflow of the scvi-tools skill, part of Anthropic's bio-research plugin, the second step selects highly variable genes (HVGs). It keeps 4,000 genes because cross-system work calls for more of them, and it passes the `system` column, which labels each cell's technology, as `batch_key` so that selection considers the system.

```python
sc.pp.highly_variable_genes(
    adata,
    n_top_genes=4000,
    flavor="seurat_v3",
    batch_key="system",
    layer="counts"
)

adata = adata[:, adata.var["highly_variable"]].copy()
```

The call reads raw counts from the `counts` layer. Before the last line subsets the data, the workflow suggests an optional check that the selected HVGs are expressed in both systems.